**Using one set of agent instructions in several tools**

People who work with more than one AI tool or agentic client may want to write a capability a single time instead of once per product. That is possible when the capability is packaged in an open format that many tools and clients understand, because any skills-compatible agent can use the same folder. The format that offers this cross-product reuse is Agent Skills.